**Q: Our analysts already use the `market-researcher` Cowork plugin from anthropics/financial-services. I assumed the managed-agent version in that repo is the same agent underneath, just deployed differently. Am I right?**

Yes. The `market-researcher` managed-agent template has the same source as the `market-researcher` Cowork plugin. Its directory, `managed-agent-cookbooks/market-researcher`, is the Managed Agent cookbook for deploying that agent through `POST /v1/agents`.

Every agent in Anthropic's repository ships both ways: as a Cowork plugin that analysts install, and as a Claude Managed Agent template that a platform team deploys behind its own workflow engine. Each cookbook directory is a deploy manifest that references the canonical system prompt and skills from the matching plugin. The repository sums it up as "Same agent, same skills — pick your surface."